**`claude_args` and `scan_variables` for tests in the Claude Security GitHub Action**

`claude_args` passes arguments to Claude Code after the Claude Security GitHub Action's own. If auto mode's classifier denies a test command, a rule added there can allow it, although Claude Code drops some rules, such as `Bash(npm run:*)`. `scan_variables` names more job variables for the tests, such as `NODE_ENV`, separated by spaces or line breaks. It must name no secret.

```yaml
        with:
          claude_args: --allowedTools "Bash(npm test:*)"
          scan_variables: NODE_ENV
```